**Frontend Aesthetics Cookbook**

The Frontend Aesthetics Cookbook is a notebook in the anthropics/claude-cookbooks GitHub repository, at the path `coding/prompting_for_frontend_aesthetics.ipynb`. The README of Anthropic's Frontend Design plugin links to it under the heading "Learn More" and recommends it "for detailed guidance on prompting for high-quality frontend design." The plugin itself lives in a different repository, `claude-plugins-official`, so a reader moves from one Anthropic repository to another to reach the notebook.